**An internal search tool that must never erase anything**

A landscaping-software company is building a search box over the proposals its sales staff write in claude.ai. The developer wants the indexer to read chats, files, and projects, with no chance that a bug removes them.

The Compliance API on Claude Platform separates these powers into scopes, which are permissions selected when a key is created. A Compliance Access Key with `read:compliance_user_data` retrieves claude.ai chats, files, and projects. Deleting them requires `delete:compliance_user_data`.

A primary owner or organization owner creates the key on the API settings page in claude.ai (**API** under **Organization settings**) and selects only the read scope for the indexer. A delete call from that key returns a 403 whose message lists the missing scope after `Needed:`. A later cleanup job can have its own key that carries the delete scope.